The `scope` attribute of `anthropic_beta_spend_limit`, the spend limit resource in the Anthropic Terraform provider, has three optional nested blocks. The `organization` block lists no attributes. The `user` block takes `user_id`, the tagged ID of the member the limit applies to. The `workspace` block takes `workspace_id`, the tagged ID of the workspace the limit applies to. A user scope with a sample ID looks like this:

```terraform
scope = { user = { user_id = "user_01WxYzAbCdEfGhJkMnPqRsTu" } }
```